# First run of litigation-legal's `/cold-start-interview`: the opening steps in order

The litigation-legal plugin, part of Anthropic's claude-for-legal repository, is configured through an interview skill called `/cold-start-interview`. For a user who has never set up a claude-for-legal plugin, the skill lays out these early steps.

1. **Profile lookup.** Claude checks for the shared company profile at `~/.claude/plugins/config/claude-for-legal/company-profile.md`. A first-time user has none, so the company questions are held for later.

2. **Install scope check.** Before the orientation, if the working directory sits inside a project and not the home directory, Claude warns once that the plugin may be project-scoped and able to read only files in that directory. The user either continues and moves files into the folder, or pauses to reinstall user-scoped as QUICKSTART.md describes. In the home directory the check passes silently.

3. **Fork-first preamble.** In 3-4 short lines, the plugin says it serves people who work litigation: in-house portfolio managers, firm lawyers drafting briefs and doing discovery, or solo practitioners doing both. Others are pointed to `/legal-builder-hub:related-skills-surfacer`. It then asks quick or full. Quick setup takes about 2 minutes and records role, practice setting, plaintiff or defense default and active matter count, with working defaults for risk calibration, house brief style and privilege conventions.

4. **Orientation.** Claude explains what the plugin maintains: a practice profile, a matter ledger in `_log.yaml`, per-matter files (chronology, hold notices, histories, privilege logs) and a work-product archive. What it learns goes into a plain-text file read every time, and any answer can be changed later.

5. **Company questions.** With the fork and orientation done, Claude asks about the company, writes the shared profile from `references/company-profile-template.md`, tells the user the other legal plugins will read it and skip those questions, and goes on to the litigation-specific questions.